A developer who wants a JavaScript or Node project's packages checked for known vulnerabilities can find a plugin for that job in the Claude marketplace. The same plugin also adds runtime protection to the project and hands over a single link that connects the developer's Patchstack account. Its name is Patchstack, and its listing is at claude.com/marketplace/plugins/patchstack.